A recruiter named Tomás has drafted an offer for a data analyst and wants to know whether the numbers will hold up against other employers. He has Anthropic's HR plugin, from the anthropics/knowledge-work-plugins repository, but is unsure how to start the pay analysis.

The plugin's `comp-analysis` skill is invoked with a slash command:

```
/comp-analysis $ARGUMENTS
```

Its argument hint is "<role, level, or dataset>", so Tomás would put the role and level, or his pay data, where `$ARGUMENTS` stands. The skill's description also lists trigger phrases: "what should we pay a [role]", "is this offer competitive" and "model this equity grant". Uploading comp data to find outliers and retention risks is listed as a trigger too. His question is nearly word for word the second phrase.